**`client.beta.messages.create` with memory and clearing enabled**

In the Claude API's Python SDK, `client.beta.messages.create` accepts the memory tool and context editing (beta) in a single call. The memory tool, which lets Claude keep notes in files, is declared in `tools`. The strategy that removes old tool results goes in `context_management`, and `betas` carries the beta name.

```python
client = anthropic.Anthropic()

response = client.beta.messages.create(
    model="claude-opus-5-6",
    max_tokens=4096,
    messages=[{"role": "user", "content": "Hello"}],
    tools=[{"type": "memory_20250818", "name": "memory"}],
    betas=["context-management-2025-06-27"],
    context_management={"edits": [{"type": "clear_tool_uses_20250919"}]},
)
```

The API doesn't warn Claude Opus 5.6 before clearing, so test whether it saves what it needs in time.